"We want to pick who holds our safety data" and "we want your team or ours to look at the findings from safety monitoring, not Anthropic's team" are two requests with one answer. If customers of your Claude product say either, they fit a beta capability that Anthropic must approve your company to offer. It puts their safety data in a bucket that you or they hold, and its name is Enterprise Frontier Safeguards (EFS).